Set `inference.gateway.streaming` to `false` if your `anthropic-messages` model gateway doesn't accept streaming and you are upgrading self-hosted Claude Managed Agents from 0.16.0 or earlier. Such a gateway sits between your server and your inference provider, and its rejection of streaming can make the new release's model calls fail. Following the general rule for upgrade preparation, the value goes in the new release's files.